A URL block request asks Anthropic to block access to a URL that already appears in Claude outputs, and it is available for all content types. The site owner submits the request by email and includes the information necessary to prove they own the URL. Anthropic accepts any of these as proof: an ICANN registration, a WHOIS lookup result, a domain registration payment receipt, an SSL certificate, or use of a domain-specific email address.